The CI/CD integration and deployment play belongs to Stage 5: Deploy of Anthropic's "AI-native SDLC playbook", written by Louis Claxton and dated August 21, 2026. SDLC stands for software development lifecycle. The play has four parts: run Claude Code non-interactively inside the CI/CD pipeline, sandbox the execution so long-running agents run safely, expose deployment through MCP integrations, and rehearse the rollback paths before the agent ever needs them. The playbook contrasts this with traditional pipelines, which run deterministic scripts and leave judgment work, such as triaging a flaky test or writing the changelog, waiting for a human.